Not every domain can be verified, yet an agent working in one still needs a signal to improve from. Two sources remain. Golden outputs, in the places where they are available, support deterministic evals, and those should be leaned on. Human feedback is the other source, and when it can't be avoided it should come only from domain experts rather than from everyone. The Warp team gives this guidance for self-improving agents in non-verifiable domains.